**I vouched for a fork's commit with the rerun command and Code Review ran. Doesn't that count as my approval in Claude Approvals?**

No. Vouching and approving are two separate steps. Commenting `@claude approvals rerun` with the latest commit's full SHA vouches for that commit, which lets classifiers such as Code Review run for it. It isn't an approval.

Outside observe mode, if a rule covers a changed file, the **Claude Approvals** check on a fork's pull request still needs an approval from a maintainer (someone with write access) other than the opener before it can pass. If you didn't open the pull request, you can approve too, for example in a new comment with only this text:

```
@claude approve <full SHA of the commit>
```

A fork's pull request requires the SHA there.